**`"response_inclusion": "excluded"` on `web_search` and `web_fetch`**

On the Messages API, this setting keeps the results of `web_search` and `web_fetch` inside the code execution sandbox when Claude calls those tools from code, so the results do not appear in the response. The rest of the response is unaffected: thinking, text, `server_tool_use`, code-execution results, and compaction still round-trip, which the Claude Cookbook's Python harness does with `model_dump()`.

```python
{
    "type": "web_search_20260318",
    "name": "web_search",
    "max_uses": 10_000,
    "allowed_callers": ["code_execution_20260521"],
    "response_inclusion": "excluded",
}
```